**Turning off a switch under Permissions just pauses my Claude-made Android widget, right? Nothing gets erased?**

That's only partly right. Turning off the switch does pause the widget until you tap "Allow" again. But if the widget uses a connected app (a connector) or data from a scheduled task, taking back its access also deletes the widget's saved data, including the counts and lists you entered. The Claude app asks first in that case. The switch is on the widget's page: tap the menu at the top, then "Permissions." This applies to home screen widgets that Claude makes in the Claude app for Android, in beta on Pro, Max and Ultra plans.